Unthread is described in its Claude marketplace listing as a "support intelligence layer". The listing invites users to make Unthread a native part of their AI workflow, and it says this layer helps them stay on top of how their helpdesk is performing. The phrase is the listing's own characterization of the Unthread plugin for Claude.